**I heard I can stay inside a Claude chat and still get Higgsfield to make the media. Is that true, and does it cover audio?**

Yes, once you connect Higgsfield MCP to Claude. Higgsfield MCP is what links Claude to Higgsfield AI, an AI creative production platform listed on the Claude Marketplace. With that connection in place, you can develop ideas and generate images, videos, and voiceovers in the same Claude conversation. Voiceovers are the audio format the listing names for this feature, which it describes under the heading "Create directly from Claude." The brainstorming and the generated media share one conversation.